**Q: New here. People keep saying "prompt engineering" when they talk about Claude. Is that just a fancy name for typing a question?**

It is more deliberate than that. Prompt engineering is a set of best practices for writing prompts and improving them. The practices aim at two things: helping Claude understand exactly what you are asking for, and helping it understand how you want it to respond.

You can think of it as the craft of prompt writing, or as a toolkit you reach for when drafting and revising. Multishot prompting and structuring a prompt with XML tags are two of the techniques in that toolkit. Measuring whether the finished prompt works is a separate activity, called prompt evaluation.